**Q: Telemetry destination got auto-disabled. How do I find out why?**

Read the `trigger` field on the `platform_telemetry_destination_auto_disabled` activity in the Claude Compliance API feed (`GET /v1/compliance/activities`). It takes one of four values:

- `"sustained_failure"`: deliveries failed for longer than Anthropic allows.
- `"invalid_address"`: deliveries failed for that same length of time, and the hostname does not resolve to a public address.
- `"redirect"`: the endpoint answered with an HTTP redirect.
- `"unspecified"`: none of the named reasons is given.

With `"invalid_address"`, look at how the hostname resolves. With `"redirect"`, look at why your endpoint redirects the request. Whichever value appears, the destination receives no telemetry until an administrator enables it again.